Joining a Zoom Video SDK session takes a signature, and in the Next.js examples of the partner-built Zoom plugin for Claude (Anthropic's knowledge-work-plugins repository) that signature is a JSON Web Token made on the server. Its header is `{ alg: 'HS256', typ: 'JWT' }`. The signing call takes four arguments: the algorithm name, the header as a string, the claims payload as a string, and the SDK secret.

```typescript
KJUR.jws.JWS.sign('HS256', JSON.stringify(header), JSON.stringify(payload), process.env.ZOOM_SDK_SECRET!)
```

Both the App Router and Pages Router versions get `KJUR` from `import KJUR from 'jsrsasign';`.